Jobs for a Go subtitle-translation pipeline are pulled from a queue by whichever machine is free. Episode one of a series moved to a backup model after Claude refused, yet the machine handling episode two knows nothing about that.

The beta client-side fallback middleware remembers the takeover in a `BetaFallbackState`, which exists only in memory. To carry it between processes, store its index with the job and set that index on a new state:

```go
state := &betafallback.BetaFallbackState{}
state.SetIndex(savedIndex)
// send with betafallback.WithBetaFallbackState(state)
savedIndex = state.Index()
```

The name differs across the Claude SDKs: `index` in Python, TypeScript, PHP, and Ruby, `Index` in C#, `Index()` and `SetIndex()` in Go, and `index()` in Java. The index is a position in the fallback list, so a state used with a shorter list raises an error.